**A blocked task or missing connectors in Claude Code on the web**

If an admin turns the feature off, or another setting stops a user's task from running, that user can receive a notification about it. If a task that Claude created during a session gets saved lacking the connectors Claude wanted, a card offering to add them appears often, though not always. Both behaviors arrived on January 5, 2027 in Claude Code 2.1.359, and both concern scheduled tasks in Claude Code on the web.